"It loads for me" is the only evidence so far that a tabletop-RPG campaign assistant's Idira setup can be seen by Anthropic, and the person saying it was on the company network.

Claude Workload Identity Federation depends on Anthropic fetching the public keys of the Idira Secure Workload Access (SWA) trust domain. A fair test requests the OpenID Connect (OIDC) discovery document from outside the network and sends no credentials. The URL is the trust domain's own `oidc_discovery_url`, in place of this example:

```bash
curl -sS "https://acme.secretsmgr.cyberark.cloud/api/swa/trust-domains/prod.example.com/.well-known/openid-configuration"
```

Two checks follow. First, `issuer` in the response has to match the issuer URL exactly. Second, a request to the `jwks_uri` URL from that response has to return `keys` that isn't empty. A failure of either request means the reachability problem needs attention before the setup continues.